**I'm new to administering this. I tested our GitHub Enterprise Server connection for Claude Code, and the result mentioned a "second test". I only ran one. What is it?**

Testing a GitHub Enterprise Server (GHES) connection can report on a second test, which connects to your instance the way Anthropic-hosted cloud sessions do. You may see it mentioned in one of two messages:

```text
Connection test passed, but a second test failed.
Connection test passed, but a second test could not run.
```

For the first message, an instance behind a firewall should allow all of Anthropic's outbound IP addresses, since the second test can come from different addresses than the first one. For the other message, wait a few minutes and try again. Claude Code supports GHES on Team and Enterprise plans.